**I read every log, so Claude Fable 5.2's end-of-task summaries make sense to me. Is there any reason to ask for more self-contained ones?**

There is, unless you are the only reader. You followed the run, so a reference to a particular file or failed command means something to you. The people who usually receive a final report or handoff after long agentic work, such as a reviewer or the next engineer on the task, haven't seen the tool calls Claude Fable 5.2 made or the files behind its conclusions. For them, the report has to make sense on its own. A simple check is to give the final message to a colleague with no access to the transcript and ask whether they can follow it.